**`CLAUDE_HELPER_MANUAL_RUN`**

`CLAUDE_HELPER_MANUAL_RUN=1` is a legacy environment variable that Claude Desktop on 3P passes to the credential helper, the executable that prints the inference token. It is set when `CLAUDE_HELPER_CONTEXT` equals `setup-test`, meaning the connection test in the in-app configuration window. It remains for scripts written before the context variable existed. A new script should branch on `CLAUDE_HELPER_CONTEXT`.